**Choosing a raw media sample by format and direction**

In the Zoom Video SDK Windows samples, video and screen share move as YUV420 frames and audio moves as PCM samples. To pull media out of a session, remote video is covered by VSDK_getRawVideo, session audio by VSDK_getRawAudio, and screen share by VSDK_getRawShare. To push media in, a virtual camera is covered by VSDK_sendRawVideo, a virtual mic by VSDK_sendRawAudio, and a custom screen share by VSDK_sendRawShare. The Zoom plugin's samples guide calls these two categories "Raw Data Capture" and "Raw Data Injection".